**Q: Web search and page fetching for a Claude Managed Agents researcher: what goes in `tools`? Python SDK.**

Use the agent toolset and enable the two web tools by name in its `configs` list:

```python
tools=[{"type": "agent_toolset_20260401",
        "default_config": {"permission_policy": {"type": "auto"}},
        "configs": [{"name": n, "enabled": True} for n in ("web_fetch", "web_search")]}]
```

Pass that list to `client.beta.agents.create`, which is part of the Managed Agents beta. The comprehension produces one entry for `web_fetch` and one for `web_search`, each with `"enabled": True`, while `default_config` sets the permission policy to `auto`. If the agent delegates to copies of itself through a `{"type": "self"}` roster entry, the copies have the same tools and therefore the same web access. A separate worker agent runs on its own `tools` list, so enable the web tools there as well.